Lab technicians using a sample-tracking assistant complain that the screen sits blank while Claude works out a reply. The developer wants a short line of status text during the wait and tries thinking titles, the Claude feature that shows a brief status line while Claude thinks. She adds the beta header `thinking-display-titles-2026-12-01` to her Messages API calls, and every call returns a 400 error.

Her employer's account is a HIPAA-enabled organization, which explains the failure. Thinking, the reasoning Claude does before it answers, is HIPAA eligible, but thinking titles are excluded from that eligibility. Any request from a HIPAA-enabled organization that sends this header is rejected with a 400. The fix is to remove the header and drop the titles from the design. Requests to `/v1/messages` with `thinking` remain HIPAA eligible without it.